**Listening to the Activity Feed for tag edits, getting nothing**

*My sync job watches the Compliance API Activity Feed so it can refresh cost codes on local Cowork and Claude Code sessions. No events ever arrive. Bug?*

That is expected: the Activity Feed doesn't record tag changes on local sessions, which are the sessions that run on users' machines. Poll the list endpoint, `GET /v1/compliance/apps/sessions/local`, with the `updated_at.gte` filter and overlap consecutive windows. Set each run's `updated_at.gte` a few minutes before the previous run's start time, because an exact bound can permanently drop a session whose final call was still indexing. Deduplicate the results on `id`. A tag change becomes visible only after the session's next Claude API call. These endpoints require a Claude Enterprise organization.